**`/readyz` on our self-hosted Agent Proxy returns 503, and the log is full of heartbeats refused with 401 or 403. How do I find out why?**

Use the `doctor` command. Run it on the proxy's machine as the proxy's account, by the full path of that account's `claude`, or inside the proxy's container in Kubernetes:

```bash
claude self-hosted-agent-proxy doctor
```

On a VM whose systemd unit sets `SELF_HOSTED_AGENT_PROXY_KEY_FILE`, pass the same path with `--key-file <path>`. Then read the `API:` line of the output. If that line passes even though Anthropic is refusing the heartbeats, contact your Anthropic account team. If it fails, apply the fix that matches its message, which may point to the Agent Proxy key, a disallowed address, or something else.